Gong, a conversation intelligence platform, supplies sales call transcripts that the discover-brand skill in Tribe AI's Brand Voice plugin for Claude Cowork uses to see how a brand actually communicates in practice. The skill searches for calls tagged "won" or "closed-won", which show successful brand application, and for calls tagged "demo", "discovery" or "closing". It also filters by top performers, whose language patterns define the implicit brand voice.